Requests for a higher spend limit do not all have to be reviewed by hand, because an admin can automate that review. Spotting the members who are nearing their spend limit is possible too, as is finding those with rapidly changing usage. Anthropic lists these three abilities for admins of Claude Enterprise in its August 2026 cost guide.